Asking whether tests were run before finishing takes a `stop` rule with the pattern `.*`:

```markdown
---
name: require-tests
enabled: true
event: stop
pattern: .*
---

Did you run tests before finishing? Make sure `npm test` or equivalent was executed.
```

A reminder to remove debug logging before committing uses `event: file` with `pattern: console\.log\(` and is named `warn-console-log`. Flagging chmod 777 as a security risk and advising specific permissions uses `event: bash` with `pattern: chmod\s+777`, under the name `block-chmod-777`. All three are examples in the hookify plugin's help.